**Q: How do I make a Claude Code plugin hook run a shell script, and when is that the better choice?**

A: Use a command hook. In the plugin-dev hook-development skill, command hooks execute bash commands for deterministic checks, and one is declared with `"type": "command"`:

```json
{
  "type": "command",
  "command": "bash ${CLAUDE_PLUGIN_ROOT}/scripts/validate.sh",
  "timeout": 60
}
```

The `command` field holds the bash command, which here runs `validate.sh` from the `scripts` folder under `${CLAUDE_PLUGIN_ROOT}`. The skill says to use command hooks in four cases: fast deterministic validations, file system operations, external tool integrations and performance-critical checks. The other hook type, the prompt-based hook, relies on an LLM's judgment and is the one the skill recommends for context-aware validation.